Restricting Cowork (local mode) to accounts in your organization takes a Claude Desktop policy key, because Claude Desktop is what signs a Cowork task in. Put `forceLoginOrgUUID` in that policy with the organization ID, which an Owner can copy from claude.ai admin settings. Setting the same-named key or `forceLoginMethod` in Claude Code's managed settings isn't enough, since Cowork tasks bypass both of those checks. Verify the ID before deploying, as an unreadable value blocks sign-in with "Sign-in is blocked by this device’s configuration". On Windows, under `HKLM\SOFTWARE\Policies\Claude`:

```reg
"forceLoginOrgUUID"="xxxxxxxx-xxxx-xxxx-xxxx-xxxxxxxxxxxx"
```